**How do I show a maintainer that my vulnerability report is a real bug and not just something a scanner flagged because it looked suspicious?**

Walk them through the code path. Anthropic's guidance on submitting vulnerability reports, in the article "Preparing your security program for AI-accelerated offense," asks reporters to show three points: where the input enters, where it is mishandled, and where the consequence occurs. According to Anthropic, this walkthrough is the part of a report that distinguishes a real finding from a pattern match, meaning code that merely resembles a known flaw. Tracing the input from entry to consequence gives the maintainer something concrete to check against their own code.